**Is it safe to forward user-supplied options into `extra_body`?**

*My Ruby app lets end users send a hash of options, and I planned to pass it straight to `extra_body` on Claude API calls. My regular arguments win any name clash, right?*

No, the precedence runs the other way. In the Anthropic Ruby SDK, `extra_query`, `extra_body` and `extra_headers` are the options under `request_options:` for sending additional parameters, and they override documented parameters that share a name. In this call, the extra value replaces the documented one:

```ruby
anthropic = Anthropic::Client.new
anthropic.messages.create(
  max_tokens: 1024,
  messages: [{role: "user", content: "Hello, Claude"}],
  model: :"claude-opus-5-6",
  request_options: {extra_body: {max_tokens: 2048}}
)
```

A user-controlled hash could replace your settings the same way. For security reasons, use the `extra_` parameters only with trusted input data.